**Claude artifact invitation emails and delivery**

An artifact invitation email can go to a person who has no Claude account, since an account isn't required to receive it. Accepting the invitation does require a Claude account. When the email doesn't arrive, there are three possible reasons: the person may have unsubscribed, an earlier email to their address may have bounced, or a daily sending limit may have been reached. Inviting people by email is available in beta on Pro, Max, Ultra, Team, and Enterprise plans.